Mei administers a shared development workstation and sometimes ends stray processes with the operating system's own tools. She ends one belonging to a Claude Code conversation that was sent to the background, and it starts up again.

That restart came from Claude Code's supervisor, and v2.1.211 changed it for sessions backgrounded with `←` or `/background`. Ending the process of such a session from outside Claude Code began marking the session stopped instead of triggering a restart. The release also began honoring a stop already recorded on disk, with one exception: the stop isn't honored while a reply that you sent is still waiting to be delivered. On v2.1.211 or later, Mei can check each session's state in agent view, the research-preview screen opened with `claude agents`.